A consultant tells his help desk that he can no longer invite a client's address to a Claude.ai chat, although colleagues still share chats with each other. The help desk analyst wants to know which switch moved. The Compliance API answers this through `GET /v1/compliance/activities`, where a `ClaudeOrganizationSettingsUpdated` activity lists changed settings in its `updates` array. Three entry types are worth telling apart:

- `claude_ai_integration_sharing_enabled` covers integration sharing.
- `claude_ai_chat_sharing_enabled` covers chat sharing.
- `claude_ai_chat_external_sharing_enabled` covers external chat sharing, which means inviting addresses outside the organization.

The third type matches the consultant's complaint. For all three, `previous_value` and `current_value` are optional booleans that may be null. An entry of the external type going from `true` to `false` shows that the setting was turned off for the organization.